An architecture studio has accountants on Windows, designers on Macs, and a few engineers on Linux. The token program for its ticketing connector sits at a different path depending on the system, and the administrator was about to maintain separate configurations.

One Claude Desktop on 3P configuration can serve them all. In the `managedMcpServers` entry, the Windows path goes in `headersHelper`, the key naming the executable that prints request headers. The other paths go under `platformOverrides`, where `darwin` means macOS. Each backslash in the Windows path is doubled in JSON.

```json
{
  "name": "ticketing",
  "transport": "http",
  "url": "https://tickets.example.corp/mcp",
  "headersHelper": "C:\\Program Files\\Corp\\corp-sso-token.exe",
  "platformOverrides": {
    "darwin": { "headersHelper": "/opt/corp/bin/corp-sso-token" },
    "linux": { "headersHelper": "/opt/corp/bin/corp-sso-token" }
  }
}
```

Claude Desktop versions from before `platformOverrides` use the entry's own value everywhere, so the Macs and Linux machines need updating before their paths move.